**`<a:buFont>` and `<a:buChar>` for checkmark bullets**

`<a:buFont>` and `<a:buChar>` are the two elements with which the pitch-deck skill's XML reference (Pitch Agent plugin, anthropics/financial-services) produces checkmark bullet points in PowerPoint. Both go inside each paragraph's `<a:pPr marL="342900" indent="-342900">`. The font element selects Wingdings, and the character element gives `&#252;`, which is the checkmark in that font.

```xml
<a:p>
  <a:pPr marL="342900" indent="-342900">
    <a:buFont typeface="Wingdings" panose="05000000000000000000" pitchFamily="2" charset="2"/>
    <a:buChar char="&#252;"/>
  </a:pPr>
  <a:r>
    <a:rPr lang="en-US" sz="1400" dirty="0"/>
    <a:t>First bullet point</a:t>
  </a:r>
</a:p>
```